**Do I have to connect my live ad accounts to use PaidSync.ai's ads skills in Claude? I'm nervous about something getting changed without my say.**

A live connection is not required. The skills in the Google Ads and Meta Ads Skills plugin by PaidSync.ai can work in either of two ways: from exports that you supply, or live through the PaidSync connector bundled with the plugin. That connector connects to mcp.paidsync.ai. On the worry about unwanted edits, PaidSync.ai's listing in the Claude marketplace says that "the skills ask for your approval before any change."